While adding plan filters to a finance dashboard, a developer at an architecture software firm notices two similar-looking columns in her Claude Code usage data, one of them sometimes empty. She also assumes rows marked as subscription mean that colleagues' claude.ai plan usage is included.

The Claude Code Analytics API reports these as two separate fields. `customer_type` is the kind of customer account and is either `api` or `subscription`. `subscription_type` is the subscription type reported with the usage: `enterprise`, `team`, or `null` when there is none, so her schema has to allow nulls.

Whichever value appears, a record describes only usage authenticated against her Claude Console organization. When someone signs in to Claude Code with a Pro, Max, Team or Enterprise plan, that usage belongs to their claude.ai organization and this API doesn't return it. Claude Enterprise organizations get that activity from the Claude Enterprise Analytics API.